With a decoded v2.0 Microsoft Entra token in front of you after a failed Claude API exchange, compare two claims with the Workload Identity Federation configuration. Expect `aud` to hold the audience app registration's client ID and `iss` to hold `https://login.microsoftonline.com/<TENANT_ID>/v2.0`. Anthropic accepts nothing less than identical values, so any difference explains the denial. Correct an `aud` discrepancy in the federation rule's `audience`, and correct an `iss` discrepancy in the federation issuer's `issuer_url`.